**Learn more on a "You should know" note**

**Learn more** opens a short explanation under a note from Claude Code's "You should know" mod (v2.1.287 or later, off by default). The explanation has three choices of its own:

- **Understood** closes it and marks the topic as known.
- **Chat in main session** quotes the note into your prompt input, where you can add a question and send it to Claude.
- **Dismiss** closes it without marking the topic as known.

The main agent doesn't see a note unless you send it with **Chat in main session**.